A hostname in existing code tells you which AWS route to Claude it uses. `bedrock-runtime.{region}.amazonaws.com` means Amazon Bedrock's Converse or InvokeModel API. `bedrock-mantle.{region}.api.aws` means Amazon Bedrock's Messages API, served at `/anthropic/v1/messages`. If the host is `aws-external-anthropic.{region}.api.aws` and the paths follow the Claude API pattern `/v1/{endpoint}`, the code is talking to Claude Platform on AWS.